A migration at Rafael's logistics company is over, and the bot that ran it still has administrator standing in the organization. He wants it lowered to an ordinary developer level.

The Claude API's Update Service Account endpoint does this through the optional `organization_role` body parameter, which replaces the org-level role of a service account (a named non-human identity). It accepts `"admin"` or `"developer"`. Rafael sends this body to `POST /v1/organizations/service_accounts/{service_account_id}`:

```json
{"organization_role": "developer"}
```

Omitting the parameter, or sending `null`, leaves the role unchanged, so neither would demote the bot. The call requires an OAuth access token with the `org:admin` scope. Going the other way has an extra condition: setting the role to `admin`, even when unchanged, may need an interactive credential, which is a user OAuth token or a Console session.